**Removing or inspecting one gateway spend cap**

An administrator who no longer needs a particular cap on a Claude apps gateway identifies it by its ID, which begins with `spl_`. After removal, the admin API confirms with an object whose `type` is `"spend_limit_deleted"` and which includes the `id`. The call for this is `DELETE /v1/organizations/spend_limits/{id}`. To look at the cap first without changing anything, use the same path with a different method: `GET /v1/organizations/spend_limits/{id}`.